**Before planning a tunnel: which product, and is access granted?**

Two checks come ahead of any tunnel work. First, identify the product: a tunnel in Claude Enterprise authenticates with tunnel credentials of its own and has separate documentation, so the Claude Platform token and request headers are not the ones to use there. Second, on Claude Platform, submit an access request at https://claude.com/form/mcp-tunnels, since the feature has to be requested. The reason for that step is that MCP tunnels on Claude Platform are in research preview.